**Is there a parent class that covers every Claude TypeScript SDK exception, so I can have a fallback branch?**

`Anthropic.APIError` is that parent. The SDK's exception classes all extend it, and it has a typed `status` field, so a fallback can log `error.status` along with `error.message`. Placement matters: a `RateLimitError` is also an instance of `APIError`, so a base-class test at the top would capture it before its own branch is reached. Order the checks from most specific to least specific.

```typescript
try {
  await client.messages.create({
    model: "claude-opus-5-6",
    max_tokens: 16000,
    messages,
  });
} catch (error) {
  if (error instanceof Anthropic.RateLimitError) {
    console.error("Rate limited - retry later");
  } else if (error instanceof Anthropic.APIError) {
    console.error(`API error ${error.status}:`, error.message);
  }
}
```